`GET /v1/compliance/activities` returns the Activity Feed of the Compliance API on Claude Platform on AWS. The feed is an audit log spanning the whole organization, and access transparency events are part of it. IAM authorizes the route with `ListComplianceActivities`, an account-scoped action: the statement needs `Resource: "*"`, and naming a workspace ARN has no effect. Until the organization has set up the Compliance API, calls to this route produce an error.